Some customers of a print shop's Python chatbot never hear whether their brochure passed the slow prepress check. The bot says "I'm checking your file now" and the program exits, because its loop quits whenever a response has no tool call.

The bot uses async tools on the Claude Messages API, which answer a slow call with a `running` result and deliver the outcome later. Claude has two ways to wait for that outcome. It can call the `wait` tool, or it can end its turn with a `stop_reason` of `end_turn`.

Anthropic's example Python loop, based on the docs tutorial "Build an async tool loop", handles both. It holds a lone `wait` call while work is running. When Claude ends its turn with a call still running, the loop keeps going, waits for a call to finish, and sends the late result in a new `user` message.